Felix is a platform engineer whose company's metrics tool server authenticates with an OAuth client. There is no account to log in as and no fixed token to paste.

Claude Tag's plugin-and-credential setup is for an MCP server that needs a credential type other than a sign-in or fixed headers. It has two steps:

1. Add a plugin whose `.mcp.json` points at the server URL, from the organization's library or skills repository, wherever the server should be available. The plugin tells Claude that the server exists and how to call it.
2. Add a custom connector for the server's host where the plugin applies, for example **OAuth 2.0 client credentials** with **Allowed websites** set to `your-mcp-host.example.com`. This credential lets the call leave Claude's sandbox with auth attached.

**Allowed websites** lists the only hosts that the credential is sent to.